Typing "/" in an AI application and seeing an entry like /plan-vacation is one typical way that a Model Context Protocol (MCP) prompt appears. The same kind of template might instead turn up in a searchable command palette, behind a dedicated button because people use it often, or in a context menu that proposes it as relevant. In each case the item on offer is an MCP prompt, a template from a server that the user must invoke explicitly.